To get Claude working with a 10x Cloud Analysis account, an individual user starts in the Claude Desktop App under Settings > Extensions. Clicking "Browse extensions" opens the directory, where the user picks "10x Genomics" and then clicks "Install". Instructions follow for authenticating with the 10x Cloud Analysis account. Finishing that authentication completes the setup of the 10x Genomics extension.